The ElevenLabs <> Claude cookbook in Anthropic's claude-cookbooks repository needs two API keys: an ElevenLabs key from elevenlabs.io/app/developers/api-keys and an Anthropic key from console.anthropic.com/settings/keys. Both go in a `.env` file, which is made by copying the example file:

```bash
cp .env.example .env
```

The new file is then edited to hold the keys:

```
ELEVENLABS_API_KEY=your_elevenlabs_api_key_here
ANTHROPIC_API_KEY=sk-ant-api03-...
```